A team lead estimating the cost of attacking a scheduling-theory conjecture needs to know how many helpers start at once and how often a failed question is tried again.

In the wave step of `/math-proof:siege` (math-proof plugin for Claude Code), one worker sub-agent is launched per query file, and all of them are launched in one message. Rounds before the escalation round ESC_ROUND (4 by default) use `math-proof-worker`; from ESC_ROUND on they use `math-proof-worker-deep`, the higher-effort worker. The `answers` command of the `ledger.py` script reports which queries were answered, and those not answered get one re-run. After that the FLOOR stop rule applies. FLOOR comes from the script's verdict `WAVE n FLOOR f`, where f is the fewest queries of the wave that may come back answered or partial.